**Running a whole plugin eval suite without `Agent` and `TaskStop`**

To see how a Claude Code plugin scores when Claude has neither the `Agent` tool nor the `TaskStop` tool in any test case, give both exact names to one option of the eval command. You can tell that the removal took effect when the two tools appear in the output after the text `Removed from Claude's tools in every case`. On Claude Code v2.1.299 and newer, the option is `--disallow-tools`:

```bash
claude plugin eval . --disallow-tools Agent TaskStop
```